**`input_required` status on an MCP task**

`input_required` in a `tasks/get` response makes Claude Code read the task's `inputRequests`. That field is an object in which each key, chosen by the Model Context Protocol (MCP) server, maps to `{ method, params }`. Claude Code answers every key once by sending `tasks/update` with `{ taskId, inputResponses }`. Inside `inputResponses`, the same key maps to the result of that request. A task gets at most 16 keys served, and Claude Code ignores any keys beyond 16.